**Reading a stranger's setup script, line by line**

An open-source project that uses Claude from Rust ships the script below. Its lines tell you what the program can do with the Anthropic Rust SDK, the beta `anthropic` crate, before you open any source file.

```bash
cargo add anthropic
cargo add tokio --features macros,rt-multi-thread
cargo add anthropic --features admin
cargo add anthropic --features aws
cargo add anthropic --features foundry
```

Lines one and two install the SDK and the Tokio runtime, which the async client is used with.

Line three enables a Cargo feature, an optional part of the crate. `admin` brings in the Admin API, so expect calls to it somewhere in the project.

Lines four and five enable cloud clients: `aws` is for Claude Platform on AWS, and `foundry` is for Microsoft Foundry. They belong to a group of five platform features. The other three, absent here, are `bedrock` for Amazon Bedrock, `vertex` for Claude Models on Google Cloud (Google managed), and `google-cloud` for the Anthropic-managed offering. Enabling a feature is half the work, since the code must also import the matching module. Searching the project should turn up imports such as these:

```rust
use anthropic::platforms::aws;
use anthropic::platforms::foundry;
```

One thing the script does not show is an API version. Its absence here does not mean that calls go out without one. The Claude API has no unversioned requests, and the Rust SDK sends a version with the requests it makes to that API.